The Claude Platform on AWS is operated by Anthropic, and its data is processed outside the AWS boundary. In its May 11, 2026 announcement, Anthropic called it a first-of-its-kind offering for the company, giving customers all native Claude API features from day one. Anthropic describes it as a good option for companies that want the full Claude Platform experience.